When outstanding reconciliation differences keep growing for 3 or more consecutive periods, one suggested response is a process improvement investigation. Age can prompt escalation too: past 60 days a supervisor follows up, and past 90 days the controller or management reviews the item. These triggers are examples from the reconciliation skill in the finance plugin of Anthropic's knowledge-work-plugins repository, which tells organizations to tune such thresholds to their own materiality and risk appetite.